**references/sql-dialects.md (data-context-extractor skill)**

`references/sql-dialects.md` is the SQL dialect reference file of the data-context-extractor skill, which belongs to the data plugin in Anthropic's knowledge-work-plugins GitHub repository. The file is titled "SQL Dialect Reference." It instructs Claude to include, in each skill it generates, the dialect block that matches the user's data warehouse. Five blocks are provided: BigQuery, Snowflake, PostgreSQL/Redshift, Databricks/Spark SQL and MySQL. Its full path in the repository is:

```
data/skills/data-context-extractor/references/sql-dialects.md
```